**Q: We track costs by client-matter number. Can Claude Enterprise split spend that way so I can reconcile it against the invoice?**

It can split spend that way, but don't count on an exact reconciliation. Spend by project, a beta feature for eligible organizations, lets you add project tags such as a client-matter number or a WBS code. You then view spend per tag in Organization settings > Usage > Spend by project.

Know four limits before relying on it:

- The amounts may not match your invoice.
- Tags work only inside projects.
- Not every Claude product is covered.
- Every user in your organization can see tag names and values, so choose them with that in mind.